`client.off()` removes an event listener in the Zoom Video SDK for Web, and listeners should always be removed when a component unmounts. The React pattern registers the handler with `client.on()` inside a `useEffect` that depends on `[client]`, then returns a cleanup function passing the same event name and handler to `client.off()`.

```javascript
useEffect(() => {
  const handler = (payload) => { /* ... */ };
  client.on('peer-video-state-change', handler);

  return () => {
    client.off('peer-video-state-change', handler);
  };
}, [client]);
```